Some roles on a resource are granted automatically, with nobody sharing anything, and the Claude Compliance API feed at `GET /v1/compliance/activities` can state the reason. That reason goes in the `basis` field of the `role_assignment_granted` activity. A missing value has more than one possible meaning: the grant may be a direct share, the grantee may be the owner of an ordinary new project, or the grant may be an automatic one recorded before September 2026, when the field did not yet exist.